Tomorrow a warehouse shift-scheduling assistant gets its first long, paid evaluation against the Claude API. The runner already saves each row as its case finishes and resumes cleanly on the (case, rep) key. The developer wonders what else could ruin the run once it is underway.

Four more properties make an eval runner trustworthy:

- **A hard per-case wall-clock ceiling**, independent of stream liveness, because a hung stream can emit keepalives indefinitely.
- **Jittered backoff on 429/overloaded errors**, with capped attempts and the retry count recorded.
- **Explicit case-retry semantics**: a rule for which attempt's grade, transcript and usage are kept, strict per attempt by default.
- **A failure class on every failed attempt**: refusal, harness or serving error, timeout, or genuine failure.

All four are cheap to add tonight and expensive to discover missing in the middle of tomorrow's run.